Yuki tests a translation tool written in C#. After a package upgrade, her snapshot tests failed: logged requests that used to show Japanese text and angle brackets as backslash codes now showed the real characters.

The Anthropic C# SDK changed this in version 13.10.0 (2026-11-17). To allocate less memory for large image and PDF requests, request bodies stopped escaping `+`, `<`, `>`, `&`, `'`, backticks and most non-ASCII text as `\uXXXX`. The JSON means the same. Custom HTTP handlers, like the one Yuki logs with, began to see non-ASCII UTF-8 bytes. The raw JSON from `GetRawText()` on models and unions changed in the same way, while `ToString()` did not.

Yuki can regenerate her snapshots or compare parsed JSON. In that release, bodies the SDK rewrites stayed escaped: requests through `AnthropicVertexClient` and `AnthropicBedrockClient`, and some through `AnthropicBedrockMantleClient` and `BetaRefusalFallbackHandler`.